**Q: When `/customer-research` escalates, who gets what?**

The escalation path in the customer-research skill of Anthropic's customer-support plugin names six destinations. A subject matter expert takes technical or domain-specific questions. The product team handles roadmap, feature or capability questions. Legal/compliance receives questions on terms, privacy, security or regulation, while billing/finance gets pricing, invoice or payment-related ones. Engineering is the route for custom configurations, bugs or technical root causes. Leadership covers strategic decisions, exceptions and high-stakes situations. Under this scheme a security question goes to legal/compliance, and a question about whether the product has some capability goes to the product team.